How much will a weekly digest for an astronomy club consume? Its builder plans to have Claude read 20 news pages, two long telescope software guides and one paper, and has been counting all 23 links as equal.

They differ widely. With the web fetch tool, which retrieves webpages and PDFs into Claude's context, typical token usage looks like this:

| Content | Size | Tokens |
| --- | --- | --- |
| Average webpage | 10 kB | about 2,500 |
| Large documentation page | 100 kB | about 25,000 |
| Research paper PDF | 500 kB | about 125,000 |

By these figures the news pages total roughly 50,000 tokens, the guides another 50,000, and the single paper 125,000, more than everything else combined. On the Claude API, web fetch adds no charge of its own, so these tokens at standard rates are the cost. The tool's `max_content_tokens` parameter guards against unexpectedly large content.